A cancer registry abstractor spends her afternoons checking automated output against patient charts, and her recurring frustration is a filled-in field with no hint of which sentence it came from. The clinical-note-extract skill, in the healthcare plugin of Anthropic's anthropics/healthcare GitHub repository, is organized around this concern. The skill takes clinical notes and a schema, which is the list of variables to pull out. Its Step 2, called Extract, has the stated goal of producing one entry per schema variable, with every non-null value backed by a verbatim span, meaning text copied exactly from the note. For the abstractor, each variable in her schema gets an entry whether or not the note answers it, and any value that is filled in arrives with the words in the note that support it.